**Question:** What's a "tool runner," and did every Claude SDK get one when it was announced?

**Answer:** The tool runner automates tool handling in a conversation with Claude. It was one part of tool helpers, which launched in beta on September 17, 2025, and that launch named two SDKs: Python and TypeScript. Tool helpers were meant to simplify creating and executing tools, and besides the runner they included type-safe input validation. The same two SDKs gained a related feature on November 24, 2025: client-side compaction, which automatically manages conversation context through summarization when you use `tool_runner`. The September 17, 2025 announcement did not list SDKs for other languages.